A nonprofit's content lead, Darnell, has a spring appeal, a summer event and a year-end drive on the calendar. Each campaign has its own subfolder inside a folder named Content. He is tired of copying the brand guide into every new subfolder and restating the voice rules whenever he starts drafting with Claude.

Claude Cowork has a better arrangement for work that spans multiple campaigns: create a project from the parent Content folder. That way the brand guide and voice rules stay attached as he moves from one campaign to the next. For a single campaign, pointing Claude at one working folder with the brief, guidelines and best past pieces is enough. Since Darnell has three campaigns ahead, he makes the project from Content itself, the level above the individual campaign folders.